**Reading a prompt that warns about any saved comment**

A prompt may warn that any saved comment will be deleted and that clearing cannot be undone, yet leave out the line about a comment that couldn't be loaded, whichever refusal came earlier. For an accepted risk it says "reason." In claude.ai, the Security posture page gives this clear confirmation for an attestation valued Accepted risk or Failed on an automatic control, noted as not in effect because the control's check passes.